# Design note: running Claude Code self-hosted sessions against a Perforce source

**Context.** Our code lives in Perforce, so the runner's built-in clone cannot supply it. We operate a Claude Code self-hosted environment, a public beta on Team and Enterprise plans in which our runner process executes cloud sessions.

**Approach.** Lifecycle hooks are scripts that replace stages of the runner's per-session pipeline. We will write two, `checkout` and `post-session`, and point the runner at their directory with `--hooks-dir <path>` (`SELF_HOSTED_RUNNER_HOOKS_DIR` also works). The runner looks for executables with well-known names, and stages with no hook keep their built-in behavior.

**Checkout contract.** The hook must leave a working tree at `CLAUDE_RUNNER_CHECKOUT_PATH` at the requested revision. With a git source, even a detached HEAD would do, because the runner builds the session's working branch on top.

**Git verification.** After the hook returns, the runner checks that path for a `.git`. A Perforce tree has none, so we set `CLAUDE_RUNNER_SKIP_GIT_VERIFY=1` in the runner's environment.

**Consequence.** Working-branch creation and pushing results require a git checkout. The `post-session` hook exports outcomes instead.

**Logging and identity.** `checkout` receives `CLAUDE_RUNNER_SESSION_ID` (tagged `session_...` form, meant for logging and correlation) and `CLAUDE_RUNNER_SESSION_UUID` (canonical UUID form). For session-scoped API calls it gets `CLAUDE_RUNNER_API_BASE_URL` and `CLAUDE_CODE_SESSION_ACCESS_TOKEN`. If we place runners behind a self-hosted Agent Proxy, they must register directly before the hook can verify that token or send it anywhere except a git fetch from Anthropic-managed git.

**Hardening.** Hooks hold the runner's privileges, and session children share its UID. We bake the directory into the image so session code can't modify it; a read-only mount is the alternative.